**Server-side checks before running a custom tool call**

You can have the server evaluate every call that a Claude Managed Agents (beta) agent makes to one of your custom tools, the user-defined tools that your own code executes. Your side of the arrangement is to carry out the allowed calls and no others. The policy value that turns on the check is:

```json
{"type": "auto"}
```

Assign it to the custom tool's `permission_policy` field, which C# and Go spell `PermissionPolicy` and Java and PHP spell `permissionPolicy`.